Turning unstructured information into polished, on-brand content for marketers was the use that Anthropic's case study singled out when describing one customer's adoption of Claude. The models doing that work belonged to the Claude 3 family, which the company had built into most of its generative AI products. The customer was Copy.ai, the maker of a go-to-market AI platform.